To cut input tokens, the developer of a restaurant reservation agent set every tool to load on demand. Now nearly every conversation begins with Claude searching for the availability-check tool before it can help the diner.

The setup uses tool search with deferred loading on the Claude API: tools marked `defer_loading` have their definitions loaded only when needed, which saves paying for them as input on every turn. A deferred tool has to be found through a search first, and that step adds nothing for a tool used in almost every conversation.

The fix is to keep the 3 to 5 most used tools loaded, so Claude can call them without searching first. For this agent that could mean the tools for checking availability, creating a booking and canceling one. The developer removes `defer_loading` from those and leaves it on rarer tools, such as gift-card lookups or private-event quotes.